Fallback credit redemption is the set of Claude Platform rules around the credit token that a Claude API refusal can have. The rules state when a refusal has a token, so its presence depends on defined conditions. They also state what a retry must match, and they describe how each mode and each platform handles redemption.